**Q: I want my team to check off their own tasks in a tracker I made with Claude, but I really don't want anybody redesigning the thing. Which permission does that?**

Make them contributors. On a shared Claude artifact such as a tracker (artifacts are the docs, trackers, dashboards, and other items Claude builds from a chat), the contributor role lets a teammate enter information or check off tasks without being able to change the tracker itself.

You need to choose this role deliberately, because anyone you add starts as a commenter by default. Add each teammate, then make the ones who will be ticking boxes contributors. What you can make and share depends on your Claude plan.